Should it be one agent or two? A brewery's batch-tracking developer wants Claude to have the platform's built-in tools and also the fermentation-tank tools on the brewery's MCP server, and has sketched a separate agent for each.

One agent in Claude Managed Agents covers both, because `agent_toolset_20260401` and an `mcp_toolset` can share a `tools` list. With the Python SDK's beta namespace:

```python
agent = client.beta.agents.create(
    name="Batch Agent",
    model="claude-opus-5-6",
    mcp_servers=[
        {"type": "url", "name": "my-tools", "url": "https://my-mcp-server.example.com/sse"},
    ],
    tools=[
        {
            "type": "agent_toolset_20260401",
            "default_config": {"enabled": True, "permission_policy": {"type": "auto"}},
            "configs": [
                {"name": "web_fetch", "enabled": False},
                {"name": "web_search", "enabled": False},
            ],
        },
        {"type": "mcp_toolset", "mcp_server_name": "my-tools"},
    ],
)
```

`default_config` turns the built-in toolset on, and `configs` switches off `web_fetch` and `web_search`, which should be enabled only when the job needs the web. Under the `auto` permission policy, a call can pause for approval. If nobody is watching the run, the app answers `deny`; it never answers `allow` to every paused call.